To help volunteers at a community theater, a developer built an admin screen for their prop-tracking assistant. It has two dropdowns, one for the hosting platform and one for the Claude model. He has started writing a lookup table that shows a different model list for each platform.

The assistant is an agent in Claude Managed Agents: a saved, versioned configuration whose required `model` field names the Claude model that powers it. Model support for agent configurations is listed as "All models" on the Claude API, Amazon Bedrock, Claude Platform on AWS, and Claude Models on Google Cloud (Anthropic managed). The four platforms share that one entry, and the status on each is Beta. His table can shrink to one row with a Beta label. Amazon Bedrock still merits a note, because some agent configuration behavior differs there.